# Questions and answers: empty and parent blocks in the Slack workspace resource

These questions concern `anthropic_beta_claude_tag_slack_workspace`, a resource in the Anthropic Terraform provider. The provider is in public beta and may have breaking changes. The resource stands for a Slack workspace the organization has connected, and its `sources` schema contains nested entries named after individual settings.

**Do the entries for instructions, model and reply mode differ in structure?**
At the first level they do not. `sources.instructions`, `sources.model` and `sources.reply_mode` each list `default`, `slack_channel`, `slack_default`, `slack_grid_channel`, `slack_parent_channel` and `slack_workspace`. That makes six nested attributes in each entry, all of them read-only.

**Which identifier does `sources.model.default` hold?**
None is documented. The `default` block under `sources.model` lists no nested attributes, and neither does the `default` block under `sources.instructions`.

**Is `slack_default` any different in that respect?**
It is a separate attribute, but its schema is equally empty under both `sources.instructions` and `sources.model`. Identifiers appear only in the other four blocks, those for the channel, the parent channel, the grid channel and the workspace.

**What does `slack_parent_channel` contain?**
It has a single read-only string, `slack_channel_id`, which is the parent channel's identifier and starts with `slch_`. The word "parent" appears in the block's name and not in the field's name, so the full paths look like this:

```
sources.guest_policy.slack_parent_channel.slack_channel_id
sources.instructions.slack_parent_channel.slack_channel_id
sources.model.slack_parent_channel.slack_channel_id
```

**How many fields does that block have compared with the two default blocks?**
`slack_parent_channel` has one field. `default` and `slack_default` under `sources.instructions` and `sources.model` list none.